Batch processing and higher-effort re-runs are two Claude API cost levers that add latency. Batch adds the most, even though it is a free win, meaning a lever that cuts spend without lowering output quality. Re-running failed tasks at higher effort also lengthens the time to a result. They are among several cost levers that have this side effect. When a project cares about response time as well as spend, its cost report should state seconds beside dollars.